Commercial terms are easy to miss if only the attachments of a request for quotation are read. When a customer sends a PDF drawing package, the attached files tend to carry the technical content, and the terms often sit in the accompanying email. An email that looks like a brief cover message therefore counts as an input to extraction under the guidance of customer-inquiry-intake, the RFQ intake skill in the Claude for Manufacturing plugin.